**How to start using the VideoDB connector with Claude**

The VideoDB connector, available in the Claude marketplace, lets Claude work out what a video says and shows, find the moments that a user asks about, and deliver them as playable, shareable clips. These steps lead to a first result.

1. **Connect a VideoDB account.** Sign-in takes place in the browser, and no API key is needed in the chat.
2. **Upload local files first.** A video stored on the user's computer has to be uploaded at console.videodb.io before it is used with the connector.
3. **Point Claude at a video.** Either share a public video link or ask, "What's in my VideoDB library?" A public link and a library video are both valid starting points.
4. **Make a request.** The marketplace listing suggests three prompts to try:
   - "Break down this video shot by shot: framing, on-screen text, and pacing."
   - "Find where they discuss pricing in this video and combine those moments into one clip."
   - "Transcribe this video and add in captions."

The three suggestions ask for different kinds of output. The first requests an analysis, the second a single clip assembled from several moments, and the third a transcript together with captions.

One cost condition applies: processing uses the user's VideoDB credits.